**I've been told the Privacy Legal plugin on the Claude marketplace comes with six components. Is that right, and what are they called?**

That count is correct. Under "What's included", the Privacy Legal listing names these six:

- `cold-start-interview` learns your privacy practice and writes CLAUDE.md.
- `customize` changes one part of your privacy practice profile without repeating the whole interview.
- `dpa-review` reviews a Data Processing Agreement (DPA) against your DPA playbook.
- `dsar-response` walks through a Data Subject Access Request (DSAR) and drafts the response.
- `matter-workspace` manages matter workspaces that keep one client's or engagement's context separate from the others.
- `pia-generation` generates a Privacy Impact Assessment (PIA) in house format.